**Q: What exactly goes in `tool_choice` to make the advisor run? I'm on the Go SDK.**

With the advisor tool (beta, header `advisor-tool-2026-03-01`), your request's model, the executor, can consult a higher-intelligence advisor model mid-generation. To force that consultation on a Messages API request, give the tool choice this value:

```json
{"type": "tool", "name": "advisor"}
```

The field is `ToolChoice` in Go and C#, `toolChoice` in Java and PHP, and `tool_choice` otherwise. Two situations make the API answer with a `400 invalid_request_error`. One is an executor model that rejects forced tool use. The other is manual extended thinking, meaning `thinking: {type: "enabled"}`, in place of adaptive thinking. Check both before shipping the forced call.